**Q: The launch-review memo said "Clear to ship." That counts as legal sign-off, right?**

No. The product-legal launch-review skill in Anthropic's claude-for-legal repository says of itself: "It doesn't approve the launch. It informs the approval." The memo does include a call, which is one of Clear to ship, Ship with conditions, Blocked pending X, or Needs escalation, but the skill does not grant approval. The plugin's README describes every output as a draft for attorney review, which a lawyer reviews, verifies, and decides on. For a user whose configured role is Non-lawyer, the skill also tells Claude not to issue "Clear to ship" or "Ship with conditions" without an explicit yes that an attorney has reviewed the launch.